**Q: I've read plenty of reports where the summary says one total and the tables say another. Does the Claude for Manufacturing `data-consolidate` skill do anything to prevent that in its data quality report?**

It does. The skill keeps all of its counts in a figures block and tells Claude to reconcile that block "before writing a word from it." Two sums have to hold. Exact matches plus matches made after normalization must equal the matched total, and the normalized total must equal the sum of the mismatch classes that make it up. The skill's stated reason is that a headline which disagrees with the report's own class counts is the first thing a reader finds, and it discredits every finding beside it.